Someone who wants to read Reddit from inside Claude Desktop, whether to search posts, look into particular users or explore communities, can find a plugin for that purpose in the Claude marketplace on claude.com. The plugin is called Reddit MCP Buddy, and its marketplace page is at https://claude.com/marketplace/plugins/reddit-mcp-buddy.